**Spend limit messages from a Claude apps gateway**

A spend limit message from a Claude apps gateway, the gateway an organization hosts itself for Claude Code, means spending reached a cap that the admin set on that gateway. The cap can be the developer's own or one that is shared. The gateway blocks the developer's requests until the admin raises the cap, or until the cap resets if it's above $0.